A Claude username, the unique public @name that appears in a Claude profile link, is limited to one per Claude account and is tied to the account on which it was chosen. After choosing it, the account holder can't change, sell, or transfer it. Holding a username doesn't verify the person's identity or give them ownership of the name, and Anthropic may change, remove, or reassign it. Usernames are in beta on Ultra plans.